**Getting certificates to Claude Code inside a launcher's sandbox**

Two gateway situations call for certificates when an organization's launcher runs Claude Desktop on 3P Code sessions in its own sandbox on macOS, and in both the launcher hands them over as files. If the gateway's certificate authority is the organization's own, the launcher exports `NODE_EXTRA_CA_CERTS`. If the gateway requests a client certificate, it exports `CLAUDE_CODE_CLIENT_CERT` together with `CLAUDE_CODE_CLIENT_KEY`. Issue that client certificate to a single device or a single user, since the files are readable by any command that Claude runs in the sandbox.